Turning existing, already approved assets into a balanced Bluesky editorial calendar is the task of one skill from Automations.app. The result is a plan only, because the skill does no scheduling and no publishing. It ships in the Bluesky Posts Skills plugin in the Claude marketplace under the name `bluesky-content-repurpose-calendar`.